**Q: What do I call the new install when replacing a "This is a beta tunnel" MCP tunnel, and where do its files go?**

Name it `mcp-tunnel-3`, using that name in place of `mcp-tunnel` in each setup step and command, and keep its files in a directory of their own. The new Claude Enterprise install sits next to the old one. Follow either the Helm setup or the Docker Compose setup through the test tool call.

The name belongs to the new install only, which matters at teardown. A removal command that names `mcp-tunnel-3`, or that runs in its directory, acts on the new install and not on the old one. Remove the old install under its own name, which is `mcp-tunnel` by default.